Some hosted MCP servers need a rate limit that applies to each individual user. Without authentication, IP-based limits deliver that only for clients that connect directly, such as Claude Desktop and Claude Code, while claude.ai traffic can be limited only as one aggregate pool. When true per-user limits are required, the step that `abuse-protection.md` names is adding OAuth. That file is a reference of the `build-mcp-app` skill in Anthropic's `mcp-server-dev` plugin.